The LSEG Connector, offered in the Claude marketplace for London Stock Exchange Group's data, is described in its listing as bringing institutional-grade market data, analytics and valuation tools directly into conversational AI workflows. The listing names three things users can then do through natural language interactions: access market insights, perform complex calculations and analyze financial instruments.